On Monday afternoon an IT administrator at a hospitality group uploaded the file that delivers Claude to everyone's PowerPoint. By Tuesday morning the help desk has tickets from event planners who see nothing new and believe the rollout broke.

A one-day gap is within the expected window. When Claude for PowerPoint is deployed with the custom manifest, the XML file used when the Office Store is disabled, the add-in can take up to 72 hours to appear for the assigned users. Those users may also need to restart PowerPoint to see it. The help desk can tell the planners to close and reopen PowerPoint and to allow the full 72 hours. Once it arrives, they will find Claude in PowerPoint's Home ribbon, and on first use they sign in with their Claude credentials.